Marisol runs a small bike repair shop and uses Claude to help with the business. She wants her assistant to have its own way of exchanging emails and texts with customers, and she is browsing Claude's marketplace for something that does this.

The listing that matches is Inkbox, a plugin in the Claude marketplace at claude.com/marketplace/plugins/inkbox. Its tagline names the four messaging channels it covers: "Email, SMS, iMessage, and WhatsApp for AI agents". The page has an "Add to Claude" link for connecting it. Marisol should note two conditions that the Inkbox listing states. WhatsApp works only when it is enabled for her Inkbox identity, and voice is not part of the connector, so the assistant cannot place or answer calls.